On its attempts with the most turns, Claude Sonnet 5.5 at `xhigh` effort asked a second model for advice during Anthropic's 20-problem SWE-bench Pro check. This happened on 4 problems when Anthropic's suggested coding system prompt for advisor use was included and on 3 when it was left out. The model giving advice was Claude Opus 5.5, reached through the Claude Platform advisor tool.